**`BetaManagedAgentsSessionUsage` and `BetaManagedAgentsSessionStats`**

`BetaManagedAgentsSessionUsage` is the object in the Claude Managed Agents beta Sessions API that gives cumulative token usage for a session across all turns. All of its fields are optional. `cache_read_input_tokens` is the total of tokens read from prompt cache, and `cache_creation` covers tokens used to create prompt cache entries, broken down by cache TTL (cache lifetime). A different object, `BetaManagedAgentsSessionStats`, holds timing statistics for a session.

```
input_tokens: optional number
output_tokens: optional number
cache_read_input_tokens: optional number
cache_creation: optional BetaManagedAgentsCacheCreationUsage
active_seconds: optional number
list_cost: optional BetaMonetaryAmount or null
server_tool_use: optional BetaManagedAgentsServerToolUsage or null
```